**We've got our own servers sitting mostly idle. Could Claude write scripts against our functions there, or does that trick only exist inside Anthropic's containers?**

Your servers can do it. Programmatic tool calling, where Claude writes code that calls your tools instead of making a model round trip for every call, is a general pattern. Anthropic's hosted version on the Claude API, which needs the code execution tool at `code_execution_20260120` or later, is one of three implementations. The other two run on your infrastructure. In client-side direct execution, your application runs Claude's code locally where your functions are defined, outside any sandbox. In self-managed sandboxed execution, the code runs in a restricted container that you build and maintain yourself.